**`betaZodTool` and typed `@beta_tool` validate before running**

`betaZodTool` in the TypeScript Claude SDK and `@beta_tool` in the Python Claude SDK define tools for the Tool Runner (beta). Both check parsed tool input against the tool's schema and never call `run` on input that fails. TypeScript does this through Zod. For Python, the behavior applies when the decorated function has typed parameters. This matters for tools that set `eager_input_streaming`, since that flag removes the Claude API's own buffering and validation of the input.